A hook that installs skills as a session begins can have them usable in that very session. The TypeScript Agent SDK provides a flag for this: once the `SessionStart` hooks have finished, the directories for skills and commands are scanned again. The flag is `reloadSkills`, returned in the `SessionStart` form of `hookSpecificOutput`, which also allows `additionalContext`, `initialUserMessage`, `sessionTitle` and the string array `watchPaths`.

```typescript
{
  hookEventName: "SessionStart";
  additionalContext?: string;
  initialUserMessage?: string;
  sessionTitle?: string;
  watchPaths?: string[];
  reloadSkills?: boolean;
}
```